A linked Claude Enterprise organization without Plugins API access offers no plugin reads to an audit key, even one that reaches every organization under the parent. The same key can still read that organization's Compliance API, as it can for each linked organization. Such behavior describes an Enterprise Admin API key holding `read:org_audit` with reach to all linked organizations, which a newly created key doesn't have.